# Why "leaving it out" means different things at different depths of an agent update

An agent in Claude Managed Agents (beta) is a reusable, versioned configuration. When you update one, the effect of omitting something depends on how deep the omission sits.

At the top level, omission is safe. A request names only the fields to change, and the rest keep their stored values. An update containing just `description` leaves `system`, `tools` and `model` untouched, and a new version appears when the configuration differs from before. Removing a value therefore takes an explicit act: `null` clears `system` (`system_` in Ruby) or `description`. The `name` and `model` fields can be replaced but never cleared, because no agent may lack them.

Inside `model`, omission usually deletes. The object you send takes the place of the stored object entirely. Consider an agent whose stored model is:

```json
{"id": "claude-opus-5-6", "effort": "high", "inference_geo": "us"}
```

An update that sends `{"id": "claude-opus-5-6"}` removes `inference_geo`, the setting that pinned inference to the US. The effort level stays `high`, because `effort` is the single exception: with an unchanged `id`, an omitted `effort` keeps its stored level. Had the update named another model, the omitted `effort` would have fallen to that model's default.

Inside a custom tool, omission resets a permission. When an agent or session update sends a custom tool with no `permission_policy`, the tool's policy goes back to `always_allow`. Programs that read tools and return them in an update should verify that the field is still in the request; Java and PHP call it `permissionPolicy`, and C# and Go call it `PermissionPolicy`.

None of these rules reach an archived agent, since the API refuses to update it at all.